**I'm new to plugins and I'd like to try Keenable for web search in Claude. I assume I have to make a Keenable account and paste in an API key first, right?**

No, neither step is needed. The Keenable listing in the Claude marketplace calls the plugin keyless, and its exact words are "Keyless: no signup or API key." You therefore have no Keenable account to register and no key to obtain before using it. The plugin's web search and clean page extraction run through Keenable's hosted MCP server, and the included Keenable connector connects to api.keenable.ai. The listing offers the plugin through an "Add to Claude" link.